**Q: Can a custom classifier in Claude Approvals do anything besides return an answer? I'd like it to look at surrounding files and leave notes on the PR.**

Yes. List entries under `tools` in the classifier's `def.yml`. Claude Approvals is in public beta for Team and Enterprise organizations.

```yaml
tools: [findings, comment, code]
```

The `findings` entry lets a run read parts of the pull request's review threads, report findings as new threads, and resolve or reopen its own, with a limit of 16 open threads. With `comment`, it can post one comment of up to 5,000 characters. With `code`, it reads files beyond the diff, read-only.

Listed tools also work on pull requests from forks and outside contributors, and a pull request's author can write text that steers how a run uses them. In observe mode, a run keeps only `findings` and `code`.